**Q: I assumed my MCP server would hand out the tokens itself. Who are the actual players in MCP authorization discovery?**

Three parties appear in the example authorization discovery flow of the Model Context Protocol (MCP) specification, version 2026-07-28. The MCP client makes the requests. The MCP server acts as the OAuth resource server, meaning that it is the protected party that receives requests carrying an access token. A separate authorization server issues those access tokens.

In that flow your MCP server does not issue the token. It publishes Protected Resource Metadata (RFC 9728), whose `authorization_servers` field must list at least one authorization server. The client reads that metadata, gets a token from the authorization server, and returns to the MCP server with it.